MCP server references are a High-concern indicator in the risk tier assessment for enterprise Agent Skills. They appear as Skill instructions that reference MCP tools, written in the form `ServerName:tool_name`, where a server name and a tool name are joined by a colon. The concern is High because such a reference extends access beyond the Skill itself. Reviewers look for this pattern before approving a Skill for deployment.